# Pre-launch checklist: switching a coding assistant from Claude Fable 5.1 to Claude Fable 5.2

Work through these prompt, budget, and account checks before changing the model ID to `claude-fable-5-2`.

## Prompts

- [ ] **Sentence-length rules reviewed.** Claude Fable 5.2 follows style instructions closely. If the prompt sets a hard maximum on sentence length, the result can be choppy prose.
- [ ] **Code ownership stated.** On small coding tasks in Anthropic's testing, prompts silent on ownership led Claude Fable 5.2 to tend toward extending the structure already there and flagging neighboring problems without repairing them.

## Budget

- [ ] **Input and output rates updated.** Input falls from $10 USD to $8 USD per million tokens, and output from $50 USD to $40 USD.
- [ ] **Cache writes entered.** Claude Fable 5.2 charges $10 per million tokens for 5-minute writes and $16 for 1-hour writes.
- [ ] **Cache-read formula kept, base price changed.** Hits and refreshes cost 0.025 times base input on Claude Fable 5.2 and Claude Mythos 5.2, as they do on Claude Fable 5.1 and Claude Mythos 5.1. At the $8 base, that is $0.20 per million tokens. A spreadsheet using the multiplier needs only the new base price, while one with a hard-coded read rate needs editing.

## Account

- [ ] **Retention terms confirmed.** Claude Fable 5.2 is a Covered Model with a 30-day data retention requirement, and so is Claude Mythos 5.2. An organization under legacy zero data retention (Legacy ZDR) can use them only with express authorization from Anthropic.